A candidate Claude model has scored just under the old setup's average on the eval for a customer-support triage tool. Someone on the team calls it a tie and wants to ship the cheaper configuration.

In an eval-driven cost search, the quality floor, the score a configuration must clear, is pre-registered before round 1 with its rationale stated. The baseline's best repeat is one example of a floor. It is never the baseline mean read after the fact.

One measured migration set its floor above the baseline mean on purpose. A one-repeat score at or just under that mean is as likely below baseline as at it, so such a read is not admissible evidence of parity. The triage team's "tie" is a read of this kind. They should write down a floor and the reason for it, then begin the search rounds.